Oksana, a data analyst, clicks the login button in Claude's panel in VS Code and waits for a browser window. Nothing appears. She clicks again, gets the same silence, and starts thinking about reinstalling.

The Claude Code extension for VS Code has a manual route for the case where the browser doesn't open during sign-in. It takes three actions:

1. Go to the URL shown in the chat panel and sign in there.
2. Copy the authorization code that you receive.
3. Back in VS Code, paste the code and click **Continue**.

Oksana opens the browser herself, visits the address from the chat panel, signs in with her Anthropic account, and brings the authorization code back to the editor to finish.